`Anthropic.Helpers.Beta` is where the Anthropic C# SDK for the Claude API puts its beta helper utilities. The helper it contains by name is `BetaToolRunner`, a beta class that runs tool execution loops automatically. This namespace differs from `Anthropic.Models.Beta.Messages`, which holds beta-endpoint types such as `BetaMessage` and the `BetaTool*` classes.

```csharp
using Anthropic.Helpers.Beta; // BetaToolRunner, beta helper utilities
```